Ravi finds that another company already lists a plugin called `route-planner`. His courier startup has something similar, and he figures that `RoutePlanner` or `routeplanner` will slip past as different.

The Claude plugin directory treats those as the same name. A name that differs from another organization's plugin only in capitalization or punctuation counts as identical, and validation in the developer portal blocks it with **Name is taken**, so he can't submit until he changes it. A look-alike that isn't quite the same gets a softer result: **Name may be confused with an existing listing**, a hold under which he can submit but an Anthropic reviewer reads the version before it can go live.

Ravi avoids both by setting `name` in `plugin.json` to something no other organization uses, built on his company's name, then pushing and selecting **Re-validate**.